**Turning on adaptive thinking in the Claude Rust SDK**

The Rust SDK for the Claude API (the `anthropic` crate, which is in beta and async only) configures extended thinking with two setters on `MessageCreateParams`. The first, `.thinking()`, takes a thinking configuration. `ThinkingConfigAdaptive::new()` selects adaptive thinking, and chaining `.display(ThinkingDisplayMode::Summarized)` asks for the thinking in summarized form. The second, `.output_config()`, carries the effort level, written as `OutputConfig::new().effort(EffortLevel::High)`. Effort therefore belongs to the output config rather than to the thinking config. All of these types live in `anthropic::types::messages`. Which thinking and effort settings are accepted depends on the model.

1. Build the request params and add both setters.
2. Send the request with `client.messages().create()`.
3. Walk through `&message.content` and handle each kind of block.

```rust
use anthropic::Client;
use anthropic::types::messages::{
    ContentBlock, EffortLevel, MessageCreateParams, MessageParam, OutputConfig,
    ThinkingConfigAdaptive, ThinkingDisplayMode,
};

let client = Client::from_env()?;
let params = MessageCreateParams::new(
    "claude-opus-5-6",
    [MessageParam::user("What is the capital of France?")],
    16000,
)
.thinking(ThinkingConfigAdaptive::new().display(ThinkingDisplayMode::Summarized))
.output_config(OutputConfig::new().effort(EffortLevel::High));
let message = client.messages().create(params).await?;

for block in &message.content {
    match block {
        ContentBlock::Thinking(block) => println!("Thinking: {}", block.thinking),
        ContentBlock::Text(block) => println!("Response: {}", block.text),
        _ => {}
    }
}
```

The reply keeps reasoning and answer in separate blocks. A `ContentBlock::Thinking` holds its text in the field `thinking`, and a `ContentBlock::Text` holds its text in the field `text`. The final `_ => {}` arm is mandatory in every match on `ContentBlock`, since the API can introduce further variants.